**Asking which authentication method is permitted**

A user may be unsure which authentication methods Anthropic permits for a particular use case, since OAuth authentication is designed for ordinary use of Claude Science and other native Anthropic applications by Pro, Max, Team and Enterprise subscribers. The legal information for the Claude Science desktop app, which has closed, sends such questions to Anthropic's sales team through anthropic.com/contact-sales.